**Q: How can I tell that my Claude app's eval failures come from how the material is laid out and not from something missing?**

A: `/claude-api hillclimb` calls these structural failures and gives three signs. One: the content already exists in the artifact you're tuning, but the model didn't reach it. Two: the same review finding recurs across rounds. Three: a single dimension, such as one language or one provider, underperforms regardless of which feature you target. Any of these points to the structural bucket. Compare that with an artifact gap, where the model never had the fact and the transcript shows it guessing or searching. Structural cases call for reorganizing the artifact.